**Q: Choosing between Managed Agents and the Claude Messages API for a fact-checking bot. Answers have to cite the pages Claude loaded. Does the choice matter?**

A: It does. Claude loads pages with the web fetch tool, and in Managed Agents that tool lacks three settings: `citations`, `max_uses` (the cap on how many fetches Claude may make) and `cache_control`. A bot that depends on citations for fetched content should use the Messages API, which accepts both `citations` and `max_uses` on the `web_fetch` tool definition:

```json
{
  "type": "web_fetch_20250910",
  "name": "web_fetch",
  "max_uses": 5,
  "citations": {"enabled": true}
}
```

Managed Agents still offers domain lists (without paths) and `max_content_tokens` on the agent toolset's `web_fetch` entry, but neither one provides citations or a limit on the number of fetches.